Before recommending an automated pull request tool, a platform engineer at an online retailer has to tell her manager what its parts are, how mature each one is, and whether it can be counted on to catch everything.

For Anthropic's Claude Ship, announced November 23, 2026, there are three parts. Code Review was already generally available at launch. PR Steward and Claude Approvals were two new agents in beta. Together they take a pull request through review, fixes, and an approval decision, so that teams do not have to manage each step manually: Code Review posts findings, PR Steward works on fixes, and Claude Approvals applies the team's approval policy.

On her last question, Anthropic gives a direct warning: Claude Ship uses AI and may miss bugs, security vulnerabilities, or other issues.